Two fresh Slack channels at a water utility look identical through the API, yet Claude might behave differently in them. Neither stores a reply mode, the Claude Tag setting for how Claude takes part, so `reply_mode` is `null` in both.

History explains the gap. A dispatcher attached the pump-alarms channel to an on-call setup before Claude's first use. Such a channel can start at `always_awake`, where Claude reads and replies when it can help and doesn't stop reading on its own. The person who attached it can pick another mode.

The billing channel had no on-call attachment, and nobody chose an unstored mode for it in Slack. Claude uses `automatic` there, which can stop reading a quiet or busy channel.

A developer using the Claude Tag API (beta header `experimental-claude-tag-2026-10-21`, Claude Enterprise organizations only) should ask what people did before assuming `automatic`.